Finding `allow` rules in a project's `.claude/settings.local.json` that you never typed is normal in Claude Code, because Claude Code writes to that personal file too. Such a rule is saved when Claude requests permission for a Bash command and you give a standing approval at the prompt. The option that triggers the write is labeled "Yes, and don't ask again", and the local settings file is where to look for approvals given that way.